Hard-to-obtain resources are left out of a lesson unless the teacher steered toward them, because the lesson is meant to run on what the teacher holds. An acceptable Materials item is shipped as a page in the package, is equipment found in the classroom, or is a sourced resource listed with its exact title and source, with a link added where one could be confirmed. The `k12-lesson-plan-creation` skill for Claude for Teachers calls this the "Classroom-ready" requirement of its output contract.